**Q: I sent a `progressToken` and got nothing back until the final result. Another server sends updates but never a total. Are these servers broken?**

Both behaviors are compliant. Model Context Protocol (MCP) version 2026-07-28 leaves progress reporting to the server's discretion. When a request arrives with a `progressToken`, the server MAY choose not to send any progress notifications, MAY send them at whatever frequency it deems appropriate, and MAY omit the `total` value if it is unknown.

For your client, the token is a request for updates and carries no guarantee. Design it to cope with zero `notifications/progress` messages, with irregular timing between them, and with a missing `total`. When notifications do arrive, you can rely on the `progress` value increasing each time.